Client-side fallback doesn't turn an exhausted model list into an error. This beta Claude SDK middleware tries each fallback model after a refusal, and when all of them decline, the call returns normally with the last refusal as its response. An error handler therefore won't be triggered by this outcome. Code that needs to react when nobody answered has to look at the returned response itself.